During handoff of a call-transcript scoring tool, a new engineer finds a link to `/claude/billing/link` on the billing page. He assumes that the address belongs to Anthropic and closes the back-end ticket as unnecessary.

The ticket should be reopened. The link is the Linked billing button of Claude Platform OAuth, and `/claude/billing/link` is the `href` value in Anthropic's sample:

```html
<a class="claude-button" href="/claude/billing/link">
  <!-- the Claude logo <svg> from the sample goes here -->
  Link your Claude organization
</a>
```

That value stands for a route on the application's own back end, the one that starts the Linked billing approval. The team must build that route, and the `href` must point to it, whether at this path or at one that they choose. Claude Platform OAuth is prerelease software in beta, so its endpoints, parameters and behavior can change, and it might not be suitable for production use.